**`tools.agent_toolset_20260401`**

`tools.agent_toolset_20260401` is the agent toolset entry in the `tools` list of `anthropic_beta_bedrock_agent`, the Anthropic Terraform provider's data source for a Managed Agents agent on Amazon Bedrock. It has two attributes, both read-only. `configs` is a list of per-tool configurations, covering tools such as `bash` and `edit`. `default_config` is the resolved default configuration for agent tools.

```
tools.agent_toolset_20260401.configs         (Attributes List)
tools.agent_toolset_20260401.default_config  (Attributes)
```